Every Monday, a community organizer for a crypto project rebuilds the same activity report by hand and pastes the numbers into a forum post. He would like the report to persist, stay current and be open to anyone who follows a link.

The Allium connector for Claude supports each of those steps. The connector queries blockchain data in Claude, and users can save results as Explorer queries, the name Allium gives these saved queries. They can also add charts, build dashboards, schedule refreshes, and share public links. For the organizer, that means running the analysis once in Claude and saving it as an Explorer query. He then adds a chart, builds a dashboard, and schedules a refresh to replace the Monday rebuild. A public link goes into the forum post where the pasted numbers used to be.